Someone who wants a dashboard, a data story, a narrated short video, or a letter built from their company's numbers doesn't have to write the queries themselves. After they connect a data warehouse or another app and phrase the question in everyday language, Claude handles the query writing and assembles the output. The feature that does this is Claude Data, offered on Pro, Max, Ultra, Team, and Enterprise plans.